**Which Claude skill covers Databricks built-in AI Functions**

Databricks has built-in AI Functions for a range of text and document tasks. Among them are `ai_translate`, `ai_summarize`, `ai_classify` and `ai_extract`, along with `ai_analyze_sentiment`, `ai_similarity`, `ai_fix_grammar`, `ai_mask` and `ai_gen`, plus `ai_parse_document` and `ai_prep_search`. For Claude to work with these functions, the Databricks plugin in the Claude plugin marketplace supplies a dedicated skill, named `databricks-ai-functions`.